**When does a Python call to Claude need the `anthropic-workspace-id` header? I've seen it in some codebases and not in others.**

It depends on the kind of key. If your API key is a personal or service account key scoped to the organization, set the workspace ID in the `anthropic-workspace-id` request header. The Anthropic Python SDK has a per-request option for selecting the workspace, covered under "Select a workspace" on the Developer API keys page.

A codebase that sets the header may well be authenticating with one of those organization-scoped keys. API keys aren't the only route, either: Workload Identity Federation is also among the authentication options for the Claude API.